**Q: Turo plugin for Claude: several tools, right? One for search, others for the rest?**

That belief is mistaken as far as the listing goes. Under its "Tools" heading, the Turo listing in the Claude marketplace on claude.com names a single tool, `search_vehicles`, and no other tool appears beside it. The name fits how the plugin is presented there: its short description reads "Search Turo car rentals," and the listing invites users to search Turo's inventory of cars from its community of hosts using Claude. If you are checking which tools the listing names, `search_vehicles` is the whole list.